An agent that drafts bicycle repair guides has to install charting packages and sometimes read a manufacturer's page. Its developer keeps editing the system prompt to describe network access, with no effect.

In Claude Managed Agents (beta), that belongs in the environment, the configuration that determines how a session's sandbox is built, including networking and sandbox settings. In the Python SDK:

```python
environment = client.beta.environments.create(
    name="repair-guides-env",
    config={
        "type": "cloud",
        "networking": {"type": "limited", "allow_package_managers": True},
    },
)
```

File writes, bash commands and other tool calls run inside this sandbox, where allowing package managers lets code reach public package registries and code hosts. Web search and web fetch run outside the sandbox. Under `limited` networking, the `allowed_hosts` list still applies to them, and with no hosts listed, as above, they return no pages or search results. The developer adds the manufacturer's host to `allowed_hosts`.